**Worked example: tracing a failed check in a model with debt**

Suppose an analyst is completing a template under the 3-statement-model skill from Anthropic's financial-services repository. The master check, which aggregates every check section, reads "✗ ERRORS DETECTED - REVIEW BELOW" instead of "✓ ALL CHECKS PASS".

The skill's debug routine begins with finding the red-highlighted sections and naming the category that failed. In this hypothetical case it is the debt schedule, which has two tests: total debt (current plus long-term) must tie to the balance sheet, and the interest calculation must tie to the income statement.

Interest is circular. The loop runs Interest → Net Income → Cash → Debt Balance → Interest, so the analyst confirms the Excel setup that the skill prescribes. Iterative calculation is switched on through File → Options → Formulas → Enable iterative calculation, maximum iterations is 100, and maximum change is 0.001. The Assumptions tab should also hold a circuit breaker toggle.

Cash sits inside that loop, so the cash flow signs are compared with the skill's conventions next. Debt issuance should be positive; debt repayments, dividends and capital expenditure should be negative. In operating cash flow, depreciation and amortization and stock-based compensation are added back as positives, an increase in receivables is a negative use of cash, and an increase in payables is a positive source. Here a repayment turns out to have been entered as a positive.

The analyst also reviews the working capital checks, which tie receivables, inventory and payables to the balance sheet and flag DSO, DIO and DPO (days sales, inventory and payables outstanding) outside normal ranges. After correcting the repayment on its own tab, the analyst returns to the Checks tab to verify the fix.